Priya, an account executive at a software vendor, has a call tomorrow with a mid-sized prospect. She remembers that her team closed something similar last spring, so she spends an evening clicking through old opportunity records, trying to recall which ones matched and how they ended.

Claude can do that lookup for her. With her CRM (the system where her company records its sales opportunities) connected, Claude pulls comparable opportunities and analyzes them in seconds, then shows the patterns that matter for the conversation she is about to have. Priya tells Claude about the deal she is working on and what she wants to understand from similar ones. The analysis replaces her manual search, and it depends on the CRM connection, because Claude needs access to the deal data to find comparable opportunities.